Putting a new member into a workspace is a POST to /v1/organizations/workspaces/{workspace_id}/members. The Anthropic Go SDK (anthropic-sdk-go) performs it through `client.Organization.Workspaces.Members.Add`, given the workspace ID and an `anthropic.OrganizationWorkspaceMemberAddParams` body, and answers with one `*anthropic.WorkspaceMember`. Seeing who belongs to the workspace is a GET on that same path, made by `client.Organization.Workspaces.Members.List` with the workspace ID and an `anthropic.OrganizationWorkspaceMemberListParams` query. Its answer is a `*pagination.Page[anthropic.WorkspaceMember]`.

```go
member, err := client.Organization.Workspaces.Members.Add(ctx, workspaceID, body)
members, err := client.Organization.Workspaces.Members.List(ctx, workspaceID, query)
```